For Google Cloud and Microsoft customers, the Claude memory tool is offered on three platforms: Claude Models on Google Cloud (Anthropic managed), Claude Models on Google Cloud (Google managed) and Microsoft Foundry. Each one exposes it through the Messages API for all models, with stable status. The tool stores what Claude learns in memory files outside the context window, in storage that the developer's application controls, so that the information can be retrieved on demand in later conversations.